# Design note: URL mode elicitation without a completion signal (MCP 2026-07-28)

**Context.** Our Model Context Protocol (MCP) server uses URL mode elicitation, in which the user completes an interaction out of band, outside the MCP exchange. The implementation was built on three pieces introduced in the 2025-11-25 revision: the error `URLElicitationRequiredError` (`-32042`), the notification `notifications/elicitation/complete`, and the request field `elicitationId`. The 2026-07-28 revision removed all three (SEP-2322).

**Replacement.** The revision introduced the Multi Round-Trip Requests pattern. A server that needs more information returns an `InputRequiredResult`, marked `resultType: "input_required"`, and the client later sends the original request again. The retry is how the client finds out what happened in the out-of-band interaction. A completion message started by the server therefore no longer fits the protocol, and neither does the identifier that correlated it.

**Decisions.**

- The server returns an `InputRequiredResult` in every place where it raised `-32042`.
- The code that emitted `notifications/elicitation/complete` is deleted.
- We still need to link a retry to the elicitation that it follows. The server will generate its own identifier and encode it in `requestState`, which is where the revision places this kind of correlation.

**Rejected alternative.** We considered defining a private error code near the old one to mean "elicitation pending". The error code allocation policy in the 2026-07-28 revision rules this out within the JSON-RPC server-error range. The block from `-32020` to `-32099` is reserved for the MCP specification. The block from `-32000` to `-32019` is legacy, which means that existing SDK usage continues and new codes are not added.